Marek built a dashboard of refused file attempts in Claude.ai, and its "document name" column is blank on every row. He has spent an afternoon hunting for a parsing bug that doesn't exist.

His data comes from the Compliance API activity feed (`GET /v1/compliance/activities`), specifically the `claude_file_access_failed` activity, which records that a user was denied access to a file in Claude.ai. The `filename` field on that activity is deprecated and must not be used. It is always empty, because the file's display name is left out on purpose. Marek should drop `filename` from his code and identify each file by `claude_file_id`, which the activity always includes, with values such as "claude_file_01HX...".